Opaque strings are what Anthropic's Compliance API hands out as cursors and page tokens. The client's job is to return them unchanged. Their internal format is not stable, and parsing logic will break without notice. Here `$LAST_ID` holds the `last_id` of an earlier Activity Feed response:

```bash
curl --fail-with-body -sS -G \
  "https://api.anthropic.com/v1/compliance/activities" \
  -H "x-api-key: $ANTHROPIC_COMPLIANCE_ACCESS_KEY" \
  -H "anthropic-version: 2026-10-21" \
  --data-urlencode "after_id=$LAST_ID"
```